**Compliance API check before sending EFS traffic**

The Compliance API setting determines whether requests to an Enterprise Frontier Safeguards workspace (beta, Claude Platform) get a Transcript, the record that your team reads when reviewing a request. Verify that it is on ahead of the first request, and leave it on. Any request sent while it is off has no Transcript, which means your team can't review that request later.